Claude Fable 5.2 performs well on long-running asynchronous tasks. For that reason Anthropic recommends it for work where no one needs frequent updates. The model sometimes writes little user-facing text during long runs of tool calls, and even with a harness reminder plus system prompt text asking for an opening line and recap, several tool calls can pass between messages.